**"It's ok if you don't know"**

"It's ok if you don't know" is a phrase that Anthropic suggests telling an AI such as Claude upfront. It is one way to reduce hallucinations, which are errors in which the AI makes something up. AI models are trained to be helpful and want to give some answer even when they are unsure, and the phrase tells the model that admitting uncertainty is acceptable.